**Q: My Python code grabs the first tool request in Claude's reply and runs it. Is there any reason to look for more?**

Yes. Treat a single assistant turn as possibly holding several `tool_use` blocks, each one a separate request to run a tool, and execute and answer all of them. The Claude Cookbook notebook on extended thinking with tool use, written for Claude Sonnet 5.5 (`claude-sonnet-5-5`) with the Anthropic Python SDK, filters `response.content` by block type and iterates over every match instead of stopping at the first:

```python
tool_results = []
for tool_use_block in (b for b in response.content if b.type == "tool_use"):
    tool_result = weather(tool_use_block.input["location"])
    tool_results.append(
        {
            "type": "tool_result",
            "tool_use_id": tool_use_block.id,
            "content": json.dumps(tool_result),
        }
    )
```

Here `weather` is a local mock tool function. The generator skips thinking and text blocks, so each tool request gets its own result.